The lookback window of prompt caching can be outgrown during a Resumable Messages turn. In this beta Claude API feature, a resuming request continues a paused turn with the earlier output added to the prompt. That added output can leave the most recent cache write outside the lookback window. When it does, the result is another cache write, which is counted in the usage of the request.